After a small studio changes banks, the person responsible for its Claude API account has to look after the account's payment methods. That task is done in the Claude Console. The relevant page is called Billing, and it can be reached directly at `platform.claude.com/spending/billing`. If the studio has a standard account, major credit cards are what Anthropic accepts.